Tom, the IT administrator at a veterinary clinic group, tracks every license in a spreadsheet. The practice manager wants staff to get Claude's help inside their Claude Academy lessons, including two part-time receptionists who have no seat in the clinic's Claude organization. Tom worries that enabling this will raise the seat count.

Turning on "Claude in Academy", the setting that lets members ask Claude questions and use the lesson tools that turn a passage into a diagram or quiz them, doesn't add or use up seats. His spreadsheet stays as it is.

The requirement runs the other way: members must already have a seat in the organization to use these Claude-powered features. Staff who hold seats can use them once the setting is on. The two receptionists would need seats in the organization first, because the setting doesn't create any.